Organization-level routes in Claude Models on Google Cloud (Anthropic managed) operate on your Anthropic organization as a whole. They aren't scoped to a single workspace. The permissions checked on the Anthropic organization belong to one predefined IAM role, `roles/claude.admin`, whose display name is Claude Admin. That role consists of everything `roles/claude.user` allows, plus those organization permissions.